A recipe-planning app sends its requests straight to the Claude API, while the same company's warehouse assistant runs through Microsoft Foundry. The developer moving both to Claude Sonnet 5.6 has started a lookup table of model names per cloud and is hunting for a dated version string to pin.

Most of that table collapses to one value. The model ID `claude-sonnet-5-6` selects Claude Sonnet 5.6 on the Claude API, Claude Platform on AWS, Claude Models on Google Cloud (Anthropic managed and Google managed alike), and Microsoft Foundry. No dated string exists to pin, because the ID is fixed: it carries no date suffix and has no separate alias. In the Python SDK for the Claude API, the request names it like this:

```python
client = anthropic.Anthropic()

response = client.messages.create(
    model="claude-sonnet-5-6",
    max_tokens=4096,
    messages=[{"role": "user", "content": "Plan three dinners with lentils"}],
)
```

Amazon Bedrock is the exception, with the ID `global.anthropic.claude-sonnet-5-6`.